Rafael spent years tuning websites before joining a team that builds Model Context Protocol (MCP) servers. Asked to cut repeated requests for prompt lists, he starts sketching a custom expiry scheme of his own.

The design in MCP proposal SEP-2549 (created 2026-04-09) already follows patterns he knows. Its time-to-live (TTL) is modeled on two established web mechanisms: HTTP caching with `Cache-Control: max-age`, and DNS TTLs. The proposal points to both as long-standing evidence that time-based freshness hints are a simple, well-understood way to reduce unnecessary refetches.

In MCP the hint is the `ttlMs` field on results such as `prompts/list`. It is expressed in milliseconds, and its semantics are analogous to `max-age`. Rafael can drop his custom scheme and return `ttlMs` from the server, checking the current MCP specification and changelog for changes made after the proposal was finalized.